**Q: I want to allow Claude from one particular Slack channel only. How do I recognize that channel in the Claude Tag token, and will its ID stay the same forever?**

A: Read the `sub` (subject) claim. In every Claude Tag identity token it starts with your subject prefix and ends with one agent's ID, an agent being Claude's identity in one Slack channel. The prefix is:

```text
wimse://identity.anthropic.com/org/<your organization ID>/agent/
```

You can copy a channel's full subject from that channel's **Advanced** tab and have your authorization server accept it. The ID isn't permanent, though. Agent IDs change, for example when a Slack channel is deleted and recreated, so update your server's list of accepted subjects when that happens.